**One handover bundle, two kinds of work**

When a product designer moves between teams at a smart-lighting company, a developer assembles a handover bundle by hand: claude.ai conversations and project files from one place, Cowork and Claude Code work from another. He wants to automate it and budgets for two separate credentials.

A single Compliance Access Key with the `read:compliance_user_data` scope covers both halves through the Compliance API. It retrieves claude.ai chats, files, and projects. It also lists the sessions that users run in Claude apps and agents, such as Cowork and Claude Code, and retrieves their transcripts.

A primary owner or organization owner creates the key on the API settings page in claude.ai (**API** under **Organization settings**). A Console Admin API key is no substitute, since its Compliance API reach is the Activity Feed and Safety Cases.